**Our HIPAA-enabled Claude app hands data to an outside service through a tool. Since Claude triggered the call, is that service inside Anthropic's BAA?**

It isn't. Anthropic's HIPAA readiness for the Claude API doesn't cover data processed by external tools or services connected to your application.

Two other limits are worth checking in the same review. Flagged content and legal holds are also outside HIPAA readiness. Features in beta are generally not covered under the Business Associate Agreement (BAA) unless Anthropic's feature eligibility table explicitly lists them as eligible. Before you send protected health information (PHI) through a feature, check your signed BAA, the HIPAA Implementation Guide, and that table, because a successful request doesn't prove coverage.